Checking whether an API implementation matches its OpenAPI specification, and catching spec drift along the way, is handled in the Swagger Contract Testing plugin by running the Drift CLI. The same capability supports BDCT, which stands for Bi-Directional Contract Testing. In this Claude marketplace plugin, the skill responsible for that verification is called drift-testing.